**Q: Is there a move command in the memory tool? If the target name is taken, do I clobber it?**

Moving is handled by `rename`. In the Claude API memory tool (`memory_20250818`), that single command renames or moves either a file or a directory, from `old_path` to `new_path`:

```json
{
  "command": "rename",
  "old_path": "/memories/draft.txt",
  "new_path": "/memories/final.txt"
}
```

On success, your handler returns `"Successfully renamed {old_path} to {new_path}"`. Do not overwrite an existing destination. If `/memories/final.txt` is already there, leave both files as they are and return `"Error: The destination {new_path} already exists"`. This differs from the `create` command, where overwriting an existing file is a valid implementation choice, so check the destination explicitly before moving anything.